**Q: Imported my zip on the new computer, projects are all there, but Claude ignores the project instructions. Did the import break?**

The likelier explanation is that you haven't accepted the instructions yet. In Claude Desktop connected to Claude for Government, after you import a zip export from your old computer, Claude does not follow a project's imported instructions until you accept them.

So a project can appear under **Projects** while Claude isn't yet applying what it says. Accept the imported instructions for the project you want to work in, and Claude can then follow them. To check what arrived, the dialog at the end of the import reports what came over.